`references/example-output.md` is a file in the `data-context-extractor` skill, which belongs to the `data` plugin in Anthropic's GitHub repository anthropics/knowledge-work-plugins. It shows what a generated skill looks like once the bootstrap process has finished. The company in the example, an e-commerce business called "ShopCo", is fictional, and its data warehouse is Snowflake. The full path in the repository is `data/skills/data-context-extractor/references/example-output.md`.